Which AWS Region does a self-hosted Claude Managed Agents server call when it uses the `bedrock` provider and none is configured? It uses whichever Region the default chain of the AWS SDK finds. The `vertex` provider has no such fallback, so the location in Google Cloud's Agent Platform must always be given. Both the AWS Region and the Google Cloud location go in the same setting, `inference.region` (`CMA_INFERENCE__REGION`), which applies to those two providers alone.